The CA fingerprint tells you whether a Claude Enterprise MCP tunnel really received a new certificate authority (CA) after you deleted the setup-created one and reran setup. Print it again and set it beside the value you recorded at the start. An identical value calls for revoking nothing, rechecking the procedure's conditions, and resuming at **Delete the stored CA**. A different value lets you proceed: wait until no old pod is left on Helm and every added host has the new server certificate on Docker Compose, then test the tunnel with a tool call.